A pending change on a live Sign in with Claude app (beta) can't stay unapproved indefinitely without consequences. After 14 days with no approval from Anthropic, sign-in narrows to the OAuth app's test users, and a second edit in the meantime gives you no fresh 14 days. A declined change leads to the same limit. So does the homepage's hostname itself when it includes, or is made to resemble, `claude` or `anthropic`.